"Anthropic apps - Claude Code and computer use" is a four-lesson section of the Claude Academy course "Building with the Claude API". The lessons are Anthropic apps, Claude Code setup, Claude Code in action, and Enhancements with MCP servers, where MCP stands for Model Context Protocol. It sits between the "Model Context Protocol" section and the "Agents and workflows" section, and it lists no quiz.